According to `rendering/claude-artifact.md`, part of the `k12-lesson-plan-creation` skill in Anthropic's anthropics/k12-teacher-skills repository, a math figure's format depends on where it is going. On a Design artboard, one printed page of the lesson's canvas, it is placed as an `<svg>` element. A Claude Doc takes an uploaded picture, not pasted SVG, and an uploaded SVG drops out of the Doc's Word and PDF exports. Claude is therefore told to save a PNG for a Doc.